**Dialogue: an inherited tunnel in claude.ai**

Priya had just become Primary Owner of a Claude Enterprise organization and found an MCP tunnel, the feature that lets members use a private Model Context Protocol (MCP) server from claude.ai, already listed in the settings.

"The tunnel's page has no **Connect tokens** section," she told Marcus, who ran the infrastructure team. "Is it broken?"

"That's one of the signs of a research preview tunnel," he said. "The others are a **Beta** badge or a **Beta token** label. Any one of them identifies it."

"Then we upgrade. We have the **Tunnels** page, so we must have access."

"The page proves nothing in our case. Research preview organizations already have it, and they still need to ask for access before upgrading."

"Can I grant it myself?"

"Nobody in our organization can turn tunnels on in claude.ai. Anthropic does it per organization, and the only way is through our Anthropic account team. Send them the organization ID from **Organization settings > Organization and access**. We're on the Enterprise plan, which is required, but some compliance configurations rule tunnels out, so check ours."

"Once we're approved, who does what for a new server?"

"You start, because the Owner and Primary Owner roles both count as Owner. You create a tunnel and its tokens under **Organization settings > Tunnels**. My team takes the tokens and runs the tunnel stack in our network, which is a few containers from Anthropic's published images. You finish by adding the connector under **Organization settings > Connectors**."